# The HealthEx Connector in Claude: An Overview

Medical information is often spread across separate care providers. The HealthEx connector lets Claude work with a person's own health records by securely pulling data from all of those providers into one place. The integration depends on Claude's support for remote connectors.

Once records are connected, four kinds of requests are typical. A person can ask for a summary of their health, an explanation of lab results, help preparing questions for the next doctor's visit, or guidance on daily routines such as which exercise suits them. The answers are grounded in that person's real medical history.

The intended users are patients. They include people living with chronic conditions such as diabetes, heart disease or autoimmune illness, people whose care spans several providers or health systems, and people getting ready for a procedure, follow-up or second opinion. The connector also serves those facing a new diagnosis or confusing paperwork, health-literate readers who want clearer explanations of labs, imaging and notes, and biohackers or proactive wellness users looking for deeper insight into their history.

Access is open to Claude Pro, Max, and Ultra users in the United States, and it carries no additional charge. HealthEx itself is currently free. It is a Patient-First Privacy platform that follows the HIPAA Privacy Rule and is SOC2 compliant.

The integration has a defined limit. Claude with HealthEx is built to help people understand and take ownership of their healthcare. It is not designed to give medical advice, diagnoses, or treatment recommendations, and medical decisions should always go through a physician.